Lena's tutoring site traces its web handlers with OpenTelemetry, and she wants each Claude call to appear underneath the student question that triggered it. So far she has matched them by comparing timestamps.

The Anthropic Python SDK emits a span (a timed step in a trace) for each request, and that span becomes the child of whichever span is current. She only has to make the call inside her own span, such as a request handler or background job:

```python
tracer = trace.get_tracer("tutoring-site")
client = anthropic.Anthropic()

with tracer.start_as_current_span("answer_question"):
    reply = client.messages.create(
        model="claude-sonnet-5-5",
        max_tokens=200,
        messages=[{"role": "user", "content": "Why is the sky blue?"}],
    )
```

The trace then shows `anthropic.messages.create` nested under `answer_question`. Her outer span has status `UNSET` when her code sets none, which is harmless because backends treat `UNSET` as success. SDK tracing is in beta, so span names can change between versions.